Losing an Anthropic API key means creating a replacement, since the complete key is visible a single time. For that reason, copying is the final step of key creation and should be done immediately. This one-time display is how the Claude Console, the place where Anthropic API keys are made, presents a newly created key.